# Onboarding memo: your first week with Claude Code on our team

Welcome. These notes cover how to use Claude Code while the codebase is still unfamiliar to you.

**Let Claude teach while it works.** Run `/config` and set an output style, which adjusts how Claude communicates. Start with Explanatory: Claude describes frameworks and patterns as it goes, and that is especially useful in a new codebase. Switch to Learning when you would like Claude to coach you through changes. You can also create a custom style to tune Claude's voice.

**Look at our plugins.** A Claude Code plugin packages LSPs, MCPs, skills, agents and custom hooks, and LSPs exist for every major language. Our organization runs an internal plugin marketplace. Its reference is checked into `settings.json`, so it is auto-added for you and for every other developer. Run `/plugin` to get started. The official Anthropic plugin marketplace is the other place to install from.

**Try speaking your questions.** Newcomers have long questions, and speech is roughly 3× faster than typing, which makes prompts more detailed. The Claude Code team at Anthropic does most of its coding this way. In the CLI, run `/voice` and hold the space bar. Voice is off by default and can be disabled by organization policy, so ask an admin if it reports "not available".

**Use the cloud for extra sessions.** You are not limited to the terminal. Additional sessions can run in the cloud from claude.ai/code, and the `&` command sends a session to the cloud.